A school-timetabling application locked its PHP dependencies long ago. When a new hire copies a current Claude Managed Agents example into it, the lines that build typed objects do not work, although the same code runs in a fresh project on her machine.

The likely cause is the version of the Anthropic PHP SDK, `anthropic-ai/sdk`. Typed parameters are built with static `::with()` calls, and in versions earlier than 1.0.0 most of those calls require a `type:` argument. Anthropic's Managed Agents examples are written for 1.0.0 and newer and omit it, as in this reference to an agent (the saved model, prompt and tool configuration):

```php
BetaManagedAgentsAgentParams::with(id: $agent->id, version: $agent->version)
```

She has two ways forward. Moving the application to SDK 1.0.0 or later matches what the examples need. Staying on the old version means adding `type:` where it is required, with values checked in the PHP SDK repository and not guessed.